Half of Wen's team gets through the new LLM gateway, and the other half is rejected as unauthenticated. His auth check reads only the `x-api-key` header, and the rejected requests have nothing there.

Claude Code doesn't always put the credential in the same place. It sends the developer's gateway credential in `Authorization`, in `x-api-key`, or in both, depending on which credential variable that developer set. Wen's check should look at both headers.

The content of `Authorization` also depends on how the developer signed in:

- With company sign-in, it carries that sign-in's token.
- With a claude.ai login and no gateway credential or company sign-in, it carries the login's token.

A value in `Authorization` from Claude Code can therefore be a gateway credential, a company sign-in token, or a claude.ai login token, and Wen's gateway shouldn't assume it issued every one it sees.